Raw numbers are only part of what helps Claude build good visualizations of program data; documents about the audience or the questions at stake add useful background. To bring such material into a conversation in the Claude app, click the (+) button in the chat bar and browse for files with additional information. The connection to enable for supplying Claude with this material beyond the data files is the Google Drive integration.